An online furniture retailer has two services that call Claude through Amazon Bedrock. The returns chatbot uses the `Converse` API, while a newer review-tagging service was written for the Messages API. A developer setting up both sees two nearly identical product names and can't tell which one applies.

Amazon Bedrock offers Claude in two ways, and the API a service uses decides between them. Claude in Amazon Bedrock (`bedrock-mantle`) is for the Messages API at `/anthropic/v1/messages`. Claude on Amazon Bedrock (`bedrock-runtime`) is for the `InvokeModel` and `Converse` APIs, and for SDK clients such as `AnthropicBedrock`.

The chatbot therefore belongs with `bedrock-runtime`, because it calls `Converse`. The tagging service, sending requests to `/anthropic/v1/messages`, belongs with `bedrock-mantle`. In both cases the code authenticates with the cloud platform's credentials.